Uploads, directories, and projects each have named tools in one document plugin for Claude. Two names concern uploads: `getUploadUrl` and `uploadFileByUrl`. Four concern directories: `createDirectory`, `addFilesToDirectory`, `listDirectories`, and `listDirectory`. One, `getUserProjects`, concerns projects. The plugin that supplies these seven tools is LlamaParse, which is listed in the Claude marketplace and needs a LlamaParse account to use.